**Decision guide: bug or intended change in Claude Code 2.1.319?**

Each symptom below matches a deliberate change in Claude Code 2.1.319. Find the symptom, then check the condition.

**A skill in a subfolder does not load.** Check whether the Bash sandbox is on. If it is, skills in `.claude/skills` folders beneath the starting folder load only when you launch Claude Code in that place or move there with `/cd`.

**A command is refused where you expected a prompt.** Look for a broader deny rule. When one covers the command, the session's exact Bash or PowerShell ask rule results in a refusal.

**`which` triggers a permission prompt.** Look at its flags. The Bash tool asks first when they fall outside a lookup/display set.

**`shortcuts_list` or `shortcuts_execute` is missing.** Both were removed from Claude Code's built-in Claude in Chrome tools. They listed and started the shortcuts saved in the extension.

**All repositories is off in Code Review.** Ask whether the GitHub organization was unlinked. Unlinking turns the setting off, and it remains off after you relink until you turn it back on.

**A self-hosted runner folder ends in `-2` or `-3`.** Under `CLAUDE_RUNNER_CHECKOUT_PATH`, each repository in a session gets its own folder, and the suffix means the name was already taken in that session.

**No debug log was uploaded from a self-hosted runner.** The end-of-session upload was removed. For a failed session, look on the runner host, where the log stays unless `--remove-session-state` is set.